A graduate student finishing a thesis, a consultant drafting client reports and a novelist revising a manuscript meet at a neighborhood writing group. One of them asks whether any single tool is aimed at all three kinds of writing, and what model runs underneath it.

Lex is one such tool. It is an AI-powered writing platform that uses Claude, Anthropic's model, to give writers assistance. According to Anthropic's case study on the company, Lex helps professionals, academics and creative writers improve their content and streamline the writing process, so the consultant, the student and the novelist each fall within its intended audience.

The same case study profiles Lex as a small company located in North America, files it under the entertainment industry, and names the Claude Platform as the Anthropic product that it uses.